The known-limitations reference of the Zoom plugin, a partner-built Claude plugin in Anthropic's knowledge-work-plugins repository, has an entry on SharedArrayBuffer for the Zoom Video SDK on the web. According to that entry, some features require the SharedArrayBuffer headers shown here:

```
Cross-Origin-Opener-Policy: same-origin
Cross-Origin-Embedder-Policy: require-corp
```

The reference adds that, as of v1.11.2, this is elective for basic functionality.